**Whenever I ask an AI about my homework it just hands me the answer, and I nod along and forget it by morning. Does Claude Academy's student course say anything about this?**

It does, under the name Description, one of the 4Ds (Delegation, Description, Discernment, Diligence) in the AI Fluency for Students course. For learning, Description means steering the AI to act as a tutor or coach rather than an answer-giver. You do that steering through what you tell Claude or another assistant. The course suggests requesting questions in place of direct answers, and for problem-solving it offers this instruction: "Guide me with hints and questions, don't solve it for me". It also recommends stating that you want help learning, not completing assignments.